Owners and the Primary Owner are the only built-in roles on Claude Team and Enterprise plans that can modify roles or invite and remove Admins and Owners. Admins lack both permissions, although they are allowed to invite and remove regular members. Users have no membership management permissions of any kind.